**Q: I want Claude Code running in our CI pipeline against Claude Platform on AWS. Nobody's there to do an SSO login, so how does the job authenticate?**

Use an IAM role. For CI and other automation, give the runner a role that has permission to invoke the Anthropic service, and set `AWS_REGION`. Claude Code signs requests with SigV4 through the standard AWS credential chain, which picks up the role automatically. The job also needs the variables that route Claude Code to Claude Platform on AWS, with your own workspace ID in place of the example:

```bash
export CLAUDE_CODE_USE_ANTHROPIC_AWS=1
export ANTHROPIC_AWS_WORKSPACE_ID=wrkspc_01ABCDEFGHIJKLMN
export AWS_REGION=us-east-1
```